# How to narrow an existing Managed Agents credential to header-only

Suppose an `environment_variable` credential in a Claude Managed Agents vault was created through the API with no `injection_location`. That field controls which parts of an outbound request have the sandbox's opaque placeholder replaced by the real secret. Because it was omitted at creation, both `header` and `body` substitution are on. (This credential type is not supported with self-hosted sandboxes.)

If the service only reads its API key from a header, as most do, turn the body off. Bodies are often assembled from material the agent is handling, so they expose the secret more broadly than headers.

**Step 1: send only the field that changes.** Update the credential with this `injection_location` value:

```json
{ "body": false }
```

Updates merge field by field, so `header` keeps its current value of `true`. Creation behaves differently: there, an omitted field inside a provided object becomes `false`.

**Step 2: read the response.** It always carries both fields with their resolved values, here:

```json
{ "header": true, "body": false }
```

**Step 3: expect running sessions to follow.** A session already in progress picks up the change on its next operation.

Two mistakes produce a 400. One is leaving no location enabled. Had `header` already been `false`, the update in step 1 would disable both, and a create or update with that outcome is refused. The other is sending an explicit `null`, whether for the whole `injection_location` object or for `header` or `body`. To leave something unspecified, omit it from the request.